Tom's developers keep sending his backlog items back with questions. He manages a scheduling tool for dental offices and suspects the fault lies in how he describes what users want.

The write-spec skill in Anthropic's product-management plugin lists five common mistakes in user stories. A story can be too vague: "As a user, I want the product to be faster" never says what should be faster. It can prescribe a solution, as in "As a user, I want a dropdown menu", where it should describe the need and not the UI widget. It can state no benefit, like "As a user, I want to click a button". It can be too large: "As a user, I want to manage my team" should be broken into specific capabilities. Finally, it can have an internal focus. An engineering team wanting to refactor the database is a task, not a user story.